A script that resets Claude's Slack settings by setting each one to `null` can fail on two stored values. One determines how Claude takes part in a channel and is called the reply mode. The other is an environment that an organization owner picks in claude.ai and only some members may use, known as a restricted runner pool. Clearing either through the Claude Tag API, a Claude Enterprise-only beta, produces a `400` response.